Ten seconds is all Linear allows between delivering an `AgentSessionEvent` and seeing a response from the agent app; past that, the session is marked as failed. Any `agentActivity` satisfies the deadline, even one as minimal as `{type: "thought"}`. Accordingly, the Claude Managed Agents bridge for Linear (`managed-agents/linear` in anthropics/claude-quickstarts) instructs developers to send that acknowledgement first and to create the Managed Agents session only afterward.